**History that an async call depends on (`messages`, Claude Messages API)**

`messages` must retain different parts of an async tool call depending on the call's state. An async call is one first answered with `status: "running"`. While it is running, the `tool_use` call and every one of its results stay in the array. After it has ended, the requirement narrows: the call and its first result remain for as long as `messages` still contains any later result of that call.